Outbound-only connectivity is enough for Claude to work with an MCP server on your private network. A team that hosts a server for its build system behind the network boundary can connect it to Claude and leave every inbound port shut. The Claude Platform feature that establishes this kind of connection to private MCP servers goes by the name MCP tunnels.